# Two reads behind every Claude Tag Bundle plugin change

Software that manages plugins through the Claude Tag API (beta, for Claude Enterprise organizations only) draws on two sources, and each answers its own question. A Bundle is a named set of instructions and access, plugins included, that is attached to Slack channels or workspaces.

**What does the organization have?** The Plugins API returns the organization's plugin IDs as a paginated list, so a complete inventory means following every page. Organizations with HIPAA readiness enabled can't use it.

**What does this Bundle hold?** Get Bundle Plugins returns the whole list at once, without pagination. The response describes membership and says nothing about whether a plugin loads. Three kinds of entry can look out of place:

- A plugin that was hidden from members after it joined the Bundle
- A plugin that has stopped loading because it was deleted, withheld by content scanning, or hidden along with its marketplace
- An entry stored through claude.ai that isn't a plugin ID at all

All three can go back unchanged in an update.

The list lives in `plugin_ids`. The Java client calls it `pluginIds`, C# `PluginIds`, PHP `pluginIDs` and Go `PluginIDs`. Update Bundle Plugins accepts that field alone, so a client that copies any other field into the request body gets `400`.

The order that a read shows is also outside the caller's control. Suppose the read returns A, B, C and the update sends D, C, A. The Bundle ends up with A, C, D. The kept plugins stay in their existing order, the new plugin follows them, and B is gone because it was left out. Several new plugins would follow in the order sent.